**The `gating hook` line in `claude plugin validate` output**

`gating hook` is a line that `claude plugin validate` can print for a Claude Code mod, a plugin whose hooks are event handlers (use v2.1.287 or later). It names a hook that can refuse an action, and it states whether that hook has a `.catch` handler. For a hook on the `tool.call` event with no such handler, the line reads:

```text
gating hook without .catch: tool.call
```